Marcus administers Claude for a 200-person company and has two packaged workflows to roll out. Every employee should have the expense-policy helper from day one. The contract-review helper matters only to a handful of people, and he would prefer they pick it up themselves.

Both are Claude plugins, groups of files that teach Claude a specific job, and an organization admin has two ways to distribute one. The admin can make a plugin available for people to install, or can have it installed by default. Marcus has the expense-policy plugin installed by default, so nobody needs to go and fetch it. He makes the contract-review plugin available to install, so those who need it can add it. Plugins that an organization distributes usually come from a private marketplace the admin manages.